Fabian Hedin's Code with Claude session, "How Lovable vibecodes production software at scale", named two systems among those Lovable built to run Claude reliably at consumer scale. One was a fleet-learning layer, which catches coding mistakes. The other was an eval loop, a cycle of evaluations that gates every model release. Hedin, Lovable's Cofounder and CTO, also covered a third topic in the same talk: how to keep Lovable itself improving.